Giving every team in a Claude Enterprise org the appropriate access and tools is done with groups and custom roles, and that step comes after SSO and SCIM have been connected. Together, these two steps make up identity and access setup as Anthropic describes it for admins. The sequence is taught in a mostly demo-based Anthropic webinar with live Q&A, "Configuring Claude: Guidance for Enterprise Admins".